A freelance developer maintains one quarterly script for two client organizations. It collects transcripts of Claude sessions that ran on employees' own machines and turns them into an onboarding digest. For the first client it finds a full quarter of sessions. For the second, whose organization has HIPAA readiness enabled, only about the last month turns up.

The script isn't broken. The Compliance API calls these local session transcripts, and their retention depends on the organization. They are kept for 6 years by default, or for the organization's custom conversation retention period when a finite one is set. In organizations with HIPAA readiness enabled, they are kept for 30 days.

A quarterly schedule is too slow for the second client. To cover the whole quarter there, the script has to export each local session transcript within its 30 days and build the digest from those exported copies.